Operational telemetry from Claude Code falls outside a Claude Enterprise organization's own key in one setup: a connection made through a proxy or LLM gateway, configured with a custom `ANTHROPIC_BASE_URL`. Customer-managed encryption keys (CMEK) don't apply to the telemetry there. A team that would rather not send it can stop it with a single environment variable, `DISABLE_TELEMETRY`, whose value must be `1`.

```bash
export DISABLE_TELEMETRY=1
```